**What goes at the top of a custom output style file in Claude Code? Do I have to fill in every setting?**

None of the settings are mandatory. A Claude Code custom output style is a Markdown file whose instructions set Claude's role, tone, and response format for a session. You configure it with YAML frontmatter, a metadata block placed between `---` markers at the very top of the file. Four fields are available: `name`, `description`, `keep-coding-instructions`, and `force-for-plugin`, and every one of them is optional. Field names are lowercase words joined by hyphens, as in `keep-coding-instructions`. The instructions for Claude follow the closing marker:

```markdown
---
name: Diagrams first
description: Lead every explanation with a diagram
keep-coding-instructions: true
---

When explaining code, architecture, or data flow, start with a Mermaid diagram showing the structure, then explain in prose.
```